After a server rebuild, a property-management startup finds its tenant-reply agent stalled seconds after a job was picked up. The engineer on call traces it to a folder problem on the host and wonders how to get the stalled conversation moving again.

The agent uses Claude Managed Agents (beta) with a self-hosted sandbox, in which the SDK's `EnvironmentWorker` claims queued work and mounts the session's memory stores. A session that turns `idle` with the stop reason `requires_action` and no error event, shortly after a claim, matches a worker that failed the work item on a mount error.

Recovery takes two steps, in this order:

1. Fix the host, for example by removing a leftover store directory or making `/mnt/memory` writable for the worker user.
2. Send the `user.interrupt` event to the session.

The interrupt re-queues the work, and the next claim retries the mount.